Rolling Claude out in PowerPoint to a whole organization, or to chosen users or groups, starts in the Microsoft 365 Admin Center. An admin first enables "Let users access the Office Store", found under Settings, Org Settings, User owned apps and services. Next comes Settings, Integrated apps, Add-ins, where a Microsoft AppSource search for "Claude for Microsoft 365" finds the add-in to assign. A role activated through Microsoft Entra Privileged Identity Management makes this fail; the role must be permanently active. That procedure deploys Claude for PowerPoint.